**Every TypeScript tool runner example I've seen for Claude uses Zod. My schemas come from another system as plain JSON Schema. Am I stuck hand-rolling the loop?**

No. The idea that the Claude SDK tool runner (beta) needs a validation library is a misconception. In TypeScript, `betaTool()` accepts raw JSON Schema, so Zod is optional. Python is the same: `@beta_tool` takes raw JSON Schema, with no need for Pydantic. The other SDKs with a runner (Java, Go, Ruby, PHP and C#) define tools with plain structs, maps or classes.

Your existing schemas can therefore go straight into runner tools, and the runner still calls the API, executes your functions and returns the results until Claude stops calling tools.